Marcus, a freelance Python developer, is building a tool that reads quarterly statements for a small investment club. He has his page images and prompt assembled into a message and wants to know which model should do the per-document reading and what the request looks like.

In the Claude Cookbook recipe "Using Haiku as a sub-agent" (March 13, 2024), that reading goes to Claude Haiku 5.5, while Claude Opus 5.5 writes the prompt and the final answer. Each sub-agent, meaning one model call assigned to one document, is an ordinary Claude API request through the `anthropic` Python library:

```python
from anthropic import Anthropic

client = Anthropic()
MODEL_NAME = "claude-haiku-5-5"

response = client.messages.create(model=MODEL_NAME, max_tokens=2048, messages=messages)
```

The recipe passes three arguments: the model ID `"claude-haiku-5-5"`, `max_tokens` set to 2048, and `messages`, which holds the user message with the images and prompt. Marcus makes this same call once for each PDF.